Narrowing PeakVI's differential accessibility results to significant peaks takes two conditions that must both hold, in the single-cell ATAC-seq workflow of the scvi-tools skill from Anthropic's Bio-Research plugin. One is a magnitude cutoff above 1, applied to an absolute value so that positive and negative values both qualify. The other is a true-or-false flag in the results table `da_results`. The conditions are joined with `&`:

```python
(da_results['is_da_fdr_0.05']) & (abs(da_results['lfc_mean']) > 1)
```

The cutoff applies to the `lfc_mean` column, and the flag is the column `is_da_fdr_0.05`.